**When a person refuses or abandons an MCP elicitation on Amazon Bedrock**

In a Managed Agents session (beta) on Amazon Bedrock, answering an MCP elicitation leaves its link enabled and leaves any consent in place. The same is true of interrupting, archiving or deleting. An application that has no approval to report still distinguishes two outcomes in the `user.mcp_elicitation_response` event it sends through Send Events. An explicit refusal from the person is reported with `{"type": "decline"}` as the `response`, while walking away with no choice made is reported with `{"type": "cancel"}`.